# Decision guide: moving a chat product from Claude Sonnet 5 to Claude Opus 5.6

**Do your requests set effort?** If they do, the change in the default doesn't touch them. If they omit it, they ran at `high` on Claude Sonnet 5 and will run at `medium` on Claude Opus 5.6. The same drop applies when coming from Claude Sonnet 5.5 or from Claude Opus 5, 4.8, 4.7, 4.6 or 4.5. Either set the field to `high` or test several levels. Its name varies by SDK:

| SDK | Field |
|---|---|
| Base name | `output_config.effort` |
| Java, PHP | `outputConfig.effort` |
| C#, Go | `OutputConfig.Effort` |

**Are your prompts between 512 and 1,024 tokens?** Claude Sonnet 5 needs at least 1,024 tokens to cache a prompt, and Claude Opus 5.6 needs 512. Prompts in that range become eligible for prompt caching without edits to the code.

**Will conversations already in progress switch models?** Reasoning from Claude Sonnet 5 carries into Claude Opus 5.6, which accepts it from Claude Sonnet 5.6, Claude Opus 5.5, Claude Haiku 5.5 and their predecessors in the same classes. If some conversations began on a Claude Fable or Claude Mythos model, check the version, because only Claude Fable 5.2 and Claude Mythos 5.2 qualify.

**Does the interface stream thinking summaries?** A summary from Claude Opus 5.6 shows up after the reasoning is complete. You have two choices: display progress some other way, or use thinking titles, which are in beta, in place of summaries.

**Does the client wait for text?** If so, or if it uses LiteLLM, lengthen its timeout before switching.